**We're building two agents on Claude Managed Agents. One sorts every incoming support ticket, and the other reads a given employee's email. Should they authenticate to their MCP servers the same way?**

No, and the deciding question is whether the agent acts for one specific user.

The ticket agent works on behalf of nobody in particular, which is the case that workload authorization grants (WAG) are meant for. WAG is a beta feature on the Claude API, available by request, that lets an agent call an OAuth-protected MCP server under its own identity, with no secret for you to store. The ticket system's MCP server must support it.

The email agent acts for a particular person. For that one, skip WAG and store the user's token in a vault, the Managed Agents resource that holds credentials.